**Tools can't be sent mid-thread, so declare them at the start**

Once the Claude Messages API is storing a conversation as a message thread (beta header `message-threads-2026-08-12`), follow-up requests carry only new messages. These continue requests, marked `"thread": {"type": "continue", "previous_message_id": "<previous response id>"}`, get a 400 if they include `tools`, even as `null`. Any tool the thread needs has to be present in the request that starts it. For conversations with async tools, this covers the wait tool: list it in `tools` on the request that sends `"thread": {"type": "create"}`.